A fallback credit retry is a second attempt at a refused Claude request, sent to another model with the credit token from the refusal, under the Claude Platform beta `fallback-credit-2026-07-01`. Two billing rules cover retries where the credit doesn't apply. If the API rejects the retry, it isn't billed. If the retry is served at the normal price, that price is final, because the credit is never applied later.